**Working with scientific papers in Claude through Firecrawl**

For research on scientific papers, the Claude marketplace offers a plugin with four tools whose names refer to searching for papers, inspecting a paper, reading a paper and related papers. They belong to Firecrawl, a plugin for searching and extracting web data. The exact names are `firecrawl_research_search_papers`, `firecrawl_research_inspect_paper`, `firecrawl_research_read_paper` and `firecrawl_research_related_papers`. Two of them end in the plural "papers" and two in the singular "paper".